Tool versioning on the Claude API works through dates: most Anthropic-provided tools end their `type` string with `_YYYYMMDD`, as in `bash_20250124`. Anthropic releases a new version when a tool's behavior, schema or model support changes, and it leaves older versions available so that existing integrations continue to work. Supported models vary by tool and by tool version. The Models API lets your code check whether a model accepts web search or code execution.